Data engineer Yuki has a script that counts the rows in files that Claude Code sessions upload. For a 100 MiB upload the count came out short, as though the script had seen only part of the file.

The script is the request hook of the self-hosted Agent Proxy, and the proxy limits how much of a body the hook is shown. `SELF_HOSTED_AGENT_PROXY_HOOK_MAX_BODY_BYTES` sets the most bytes of a request's body that the hook sees, and it defaults to 64 MiB. The value must be a whole number of bytes, so Yuki writes 128 MiB as digits:

```bash
export SELF_HOSTED_AGENT_PROXY_HOOK_MAX_BODY_BYTES=134217728
```

If upload sizes are unpredictable, `0` shows the hook every body whole:

```bash
export SELF_HOSTED_AGENT_PROXY_HOOK_MAX_BODY_BYTES=0
```

The Agent Proxy reads the variable when it starts, so either change needs a restart.